**Who is Cox Communications, the company in Anthropic's June 2026 customer Q&A?**

Cox Communications is a family-owned company and the third-largest cable provider in the United States. It serves six million customers over a fiber-powered network that reaches roughly 12 million homes and businesses. Anthropic's customer Q&A on the company, dated June 25, 2026, describes Cox as the largest privately-held telecom company in the US and lists Accenture and AWS as its partners. Two Cox leaders answered the questions in that interview: Mark Greatrex, the company's president, and Eric Pace, who leads its Center of Excellence for AI.